Before downloading a Claude Enterprise file or artifact through the Compliance API, you need its ID, and there is generally no standalone listing to browse. For chat content, fetch the chat's messages and collect IDs from their `files`, `generated_files`, and `artifacts` arrays. For uploads made at the project level, call the project attachments endpoint. Only one group is listed on its own: artifacts such as Claude Docs documents, which come from List code artifacts.